An engineering manager at a logistics company is asked by his team whether they should spend an afternoon upgrading the Claude automation in their repositories. He wants a short answer to what actually gets better.

The migration guide for Claude Code Action, the GitHub action in the anthropics/claude-code-action repository, names three key improvements in v1.0 over v0.x. The first is automatic mode detection, which means there is no more manual `mode` configuration in the workflow file. The second is simplified configuration: settings are gathered into two unified inputs, `prompt` for the task text and `claude_args` for command-line style flags. The third is better SDK alignment, which the guide describes as closer integration with the Claude Code CLI. In practice, his team would delete `mode` lines and express options such as the turn limit as flags like `--max-turns` inside `claude_args`.